**Q: I'm digging through the Claude Cookbook on GitHub for the notebook that generates prompts. What's the exact file, and can I open it in Colab?**

The prompt generator notebook is `misc/metaprompt.ipynb`, on the `main` branch of the `anthropics/claude-cookbooks` repository. Its filename says "metaprompt", after the recipe it contains, which may be why it's easy to overlook when browsing for a generator. It opens in Google Colab at this address:

```
https://colab.research.google.com/github/anthropics/claude-cookbooks/blob/main/misc/metaprompt.ipynb
```

The notebook is meant for developers who don't yet have a first draft prompt for Claude. Use the metaprompt recipe to generate that draft, then improve it against your success criteria and tests.